Setting `output_dtype` on a Voyage AI embedding request chooses the data type of the returned vectors, and on models that support it this is how quantization is turned on. Quantization replaces high-precision values, such as 32-bit single-precision floats, with a lower-precision format. Moving to 8-bit integers reduces storage, memory and costs by 4x, and moving to 1-bit binary values reduces them by 32x. Claude developers meet this parameter because Anthropic offers no embedding model of its own, and Voyage AI by MongoDB is one provider they can use.